Someone who already has Claude Tag in their workspace and needs ideas for what to delegate can browse ready examples. Each example pairs a starting prompt with what Claude Tag returns, so the request and the result can be read together. Claude Academy publishes these examples as a catalog named "Tasks to try with Claude Tag in your workspace".